Wiring `.slint` UI code to Rust, C++, JS or Python is one situation that a Claude marketplace plugin is meant to help with. Four other tasks on the same kind of code fall within its stated use: writing it, editing it, debugging it and reviewing it. The part intended for all of these cases is the component named `slint`, which is included in Slint AI Plugins.